**`client.getMediaStream()` in the Zoom Video SDK for web**

`client.getMediaStream()` returns the stream object on which a Zoom Video SDK web app makes calls such as `startVideo()`, `attachVideo()` and `detachVideo()`. According to the session join pattern example in the Zoom plugin (partner-built, in anthropics/knowledge-work-plugins), it must only be called after `client.join()` has completed. The example's code therefore awaits the join first and marks the timing with a comment:

```javascript
// Step 3: Join session
await client.join(topic, signature, userName, password);

// Step 4: Get stream (ONLY AFTER JOIN!)
stream = client.getMediaStream();
```